Shared project memory is a feature of the redesigned Claude Code projects that Anthropic put into beta on September 17, 2026. A project runs work in parallel threads, and every one of those threads both adds to this memory and draws from it. The memory is common to the project's threads.